**Permissions and the first sign-in on the new device**

A single sign-in prompt after a data copy is expected in Claude Desktop on third-party (3P) when users sign in to fetch their configuration from the Enterprise Admin Console or a bootstrap server. Before that first launch, the administrator locks down the files. The user becomes their owner and can read and write them. On Windows, SYSTEM and the Administrators group retain access; apart from that, every other account is kept out of four locations: `~/.claude.json`, `~/.claude/`, the user's Claude files folder, and the application-data directory.